**List Plugin Versions and Get Plugin Version (Claude API)**

List Plugin Versions and Get Plugin Version are the two Claude API endpoints shown below for reading a Plugin's versions. The first lists a Plugin's versions, newest first. The second retrieves a single version, which can be one identified by its ID or the Plugin's newest version.

```
GET /v1/organizations/plugins/{plugin_id}/versions
GET /v1/organizations/plugins/{plugin_id}/versions/{version}
```

Both use the GET method and take the Plugin's ID in `{plugin_id}`.